**A finished draft is not a green light**

A product owner is eager to ship. The privacy write-up for her feature came back looking favorable, and she asks whether she can tell the team that the data use has been cleared.

She can't do so on the strength of the draft alone. The document came from the pia-generation skill in the privacy-legal plugin of Anthropic's claude-for-legal repository, which drafts a Privacy Impact Assessment (PIA). The skill states its limit directly: "It doesn't approve the processing. A human signs the PIA."

The skill's workflow ends by routing the PIA for sign-off, and the person who approves PIAs is recorded in `~/.claude/plugins/config/claude-for-legal/privacy-legal/CLAUDE.md`. The default template closes with a sign-off line for a name and date. Her next step is to get that approver's review and signature, since the plugin treats every output as a draft for attorney review.